**A teammate wants the analyzer to study whichever cases our Claude app failed at baseline. I'd rather shuffle. Who's right?**

You are. When hill-climbing a Claude-powered app against an eval, draw the train/test split at random, stratified by each case's first tag, `tags[0]`. The baseline score, meaning the unmodified app's result, should never decide which side a case lands on.

Your teammate's plan has two problems. First, the analyzer, which reads train transcripts and proposes changes, would see only pathological cases, so it would tune for the tail. Second, cases picked for scoring low regress toward the mean when re-run anyway, which lifts the train number whether or not a change helped. With a random split, the analyzer remains free to concentrate on the failures inside train.